When planning how long a Claude model on Microsoft Foundry can be used, start from Anthropic's general model deprecation dates, since they hold for Foundry too. Then check whether the model has a separate Foundry date, which takes the place of the general one. Such platform-specific dates are listed in Anthropic's Deprecation history.